Requests sent to the Claude Messages API endpoint `/v1/messages` with `speed: "fast"` have two data handling statuses. For HIPAA readiness, the status is eligible. For zero data retention, it is eligible too, though restrictions apply to Covered Models. These requests are what Claude Platform calls fast mode, and that endpoint and setting are the ones the two statuses cover.